**New to all this. When a Claude API feature is labeled "beta," what does that actually tell me?**

The label means that the feature is available before its general release. Anthropic offers Claude API beta features early in order to collect feedback and to test new functionality. Context editing is one example. In the Anthropic TypeScript SDK (`@anthropic-ai/sdk`), most beta features are reached through the `beta` property of the client, as in `client.beta.messages.create()`. You enable a particular one by adding its beta header, an identifier such as `context-management-2025-06-27` for context editing, to the `betas` field when creating a message. The Features overview shows the availability of all of Claude's capabilities and tools.